**Worked example: posting status updates as a user in Zoom Team Chat**

A developer wants project status updates to appear in Zoom Team Chat under her own name. She consults `build-zoom-team-chat-app`, the Team Chat reference skill in the partner-built Zoom plugin of Anthropic's knowledge-work-plugins repository.

**Placing the idea.** The skill divides common use cases into notifications, workflows, integrations and automation. Her first guess is notifications, but that category lists CI/CD build notifications, server monitoring alerts, scheduled reports and system health checks. Status updates turn up under workflows, alongside approval requests, task assignment and form submissions.

**Choosing the API.** The skill describes two integration types that are not interchangeable. The Chatbot API sends as a bot identity, which does not fit. The Team Chat API sends messages as a real authenticated user through User OAuth (`authorization_code`), with endpoints in the `/v2/chat/users/...` family, so she picks it.

**Working the checklist.** The skill's getting-started list for the Team Chat API has six items, and she takes them in order. She reads the API Selection Guide and then completes Environment Setup. Next she obtains the Client ID and Client Secret and adds the required scopes. With those in place she implements the OAuth flow. The final item is to send a first message, and she uses a status update for it.